**npm lockfiles for Claude Code plugin authors**

An npm lockfile (`npm-shrinkwrap.json` or `package-lock.json`) is the one to include if you want a plugin's dependency install to reach the most users. Claude Code runs the matched lockfile's package manager from the user's PATH, and it doesn't try the other lockfile when that package manager is missing. For a plugin distributed through an npm source, choose `npm-shrinkwrap.json`, because npm excludes `package-lock.json` from published packages.